The reference custom tool loop for Claude Managed Agents in Python keeps each call's state from the session's own events, which lets it reconnect or restart. It has two further behaviors: it answers calls side by side, and it retries failed sends. In its `send` function, an `APIError` that qualifies for a retry leads to a 10-second wait and another attempt at `sessions.events.send`.